A research software engineer in a climate lab wants Claude to read proposed changes to the lab's analysis code and leave comments. She needs to know how to state which commands it may run. In Claude Code Action, a Claude Code action for GitHub pull requests and issues, the automatic review examples do this through the `claude_args` input. The solutions guide, `docs/solutions.md` in anthropics/claude-code-action, uses the same list with and without progress tracking:

```yaml
          claude_args: |
            --allowedTools "mcp__github_inline_comment__create_inline_comment,Bash(gh pr comment:*),Bash(gh pr diff:*),Bash(gh pr view:*)"
```

The `--allowedTools` flag takes one quoted, comma-separated list. It names four tools for commenting and reviewing: the inline comment tool `mcp__github_inline_comment__create_inline_comment`, and three `Bash` entries for `gh pr comment`, `gh pr diff` and `gh pr view`. She places the block under the `with:` of the `anthropics/claude-code-action@v1` step.